An airline's operations team uses a vendor's crew-rostering assistant built on Claude, and the infrastructure engineer assumes that the vendor will host and review everything once Anthropic grants approval. With Enterprise Frontier Safeguards (EFS, in beta) through a vendor that supports it, two duties stay with the customer. The airline holds its own bucket and key, and the vendor helps set them up. The airline's own team also reviews each Safety Case, so the engineer needs to plan for reviewers as well as infrastructure. If the plan counted on Anthropic's Enterprise Data Controls for this traffic, it needs revising: Enterprise Data Controls doesn't cover requests sent through a vendor. The practical next steps are to arrange the bucket and key setup with the vendor and name internal reviewers.